The "show your working" tab in a chemistry revision app stays empty. The app streams from `claude-opus-5-6` with thinking on; the logs show thinking blocks with signatures but no words.

This is the default. The thinking display setting of the Claude Messages API decides what text `thinking_delta` events carry, and on Claude 4.7 and later models, as well as Claude Mythos Preview, it defaults to `"omitted"`, meaning no text. A block holding reasoning still streams at least one delta with an empty `thinking` string, then its signature.

Changing the setting to `"summarized"` fills the tab with a summary of Claude's reasoning. Timing depends on the model: the summary either streams while Claude thinks or arrives after the reasoning has ended. The tab needs a waiting state for the second case.